At the end of a long day, a student named Aisha tries to close Claude Desktop on her MacBook, and the app won't go away. Her plan is to hold down the power button, but the app can be ended without shutting down the computer.

On macOS, the first move is Cmd+Q. If Claude Desktop doesn't respond to that, she opens Force Quit with Cmd+Option+Esc, selects Claude in the list, and clicks Force Quit.

Her roommate's Windows laptop has a different route for the same symptom. Pressing Ctrl+Shift+Esc opens Task Manager, where he finds the Claude process and ends it.